A car-wash subscription service maps who produces and who consumes the daily file listings in its bucket, and the first draft credits Anthropic with both. The bucket is customer-held Amazon S3 storage for Claude's Enterprise Frontier Safeguards (EFS), and the listings are S3 inventory reports.

Three parties split the work. The `s3.amazonaws.com` service writes the reports under `inventory/` and `safeguards-data/inventory/`. The bucket policy statement `S3DeliversInventoryReports` allows that write only when `aws:SourceAccount` is the bucket's own account, `aws:SourceArn` is the bucket, and `s3:x-amz-acl` is `bucket-owner-full-control`.

Anthropic's maintenance role can read everything in both folders through `ReadInventoryReports`. The verify role can read only the `manifest.json` and `manifest.checksum` files, through `ReadInventoryManifests`, a statement that Anthropic did not use when the CloudFormation template was written.